Fix first, retry, or resubmit: the right move for an unsuccessful request in an asynchronous Claude batch depends on how the Message Batches API reported it. Resubmission is the response to a result of type `"expired"`. A retry is safe when the result is `"errored"` with a server error, meaning an error type other than `invalid_request_error`. A correction has to precede the retry when the errored result does carry `invalid_request_error`.